A partner preparing committee materials looks at a four-by-four grid of returns under different assumptions and cannot find the cell that represents the deal as planned.

Anthropic's lbo-model skill, part of the model-builder plugin in the financial-services GitHub repository, avoids this problem by calling for sensitivity tables with odd dimensions. In an LBO (Leveraged Buyout) model these tables should be 5×5 or 7×7, and never 4×4 or 6×6. The stated reason is that odd dimensions guarantee a true center cell.

That center cell represents the base case, meaning the model's actual assumptions. The skill tells Claude to highlight it with medium-blue fill, `#BDD7EE`, and bold font so that the base case is visually anchored. The same medium blue appears in the skill's default palette for key outputs such as IRR, MOIC and Exit Equity.